`defer_loading: true` marks a tool definition that shouldn't load into Claude's context up front, and it is one of three steps for turning on Claude Platform's tool search tool (Claude 4.5 and later models). The developer adds a tool search tool to `tools`, supplies every tool definition in that same array, and flags the ones to defer. At least one tool, normally the search tool itself, must remain non-deferred.

```python
tools=[
    {"type": "tool_search_tool_bm25_20251119", "name": "tool_search_tool_bm25"},
    {
        "name": "search_files",
        "description": "Search through files in the workspace",
        "input_schema": {
            "type": "object",
            "properties": {"query": {"type": "string"}},
            "required": ["query"],
        },
        "defer_loading": True,
    },
]
```